For a click to land in the right place on a screen larger than the model's image limits, the application has to convert in both directions. It downsizes the capture itself, sends the result to the Claude API, and then scales Claude's coordinates up to the real screen size. This is the required pattern for screenshots and zoom images returned as `tool_result` content to the computer use and browser use toolsets, where oversized images produce a validation error.